When a Managed Agents session is deleted through the Claude API's beta Delete Session endpoint, the example calls name both an API version and a beta. The version value is `2026-10-21`, and the beta value is `managed-agents-2026-04-01`. The first goes in the `anthropic-version` header and the second in the `anthropic-beta` header, as in this request to `api.anthropic.com`:

```bash
curl https://api.anthropic.com/v1/sessions/$SESSION_ID \
    -X DELETE \
    -H 'anthropic-version: 2026-10-21' \
    -H 'anthropic-beta: managed-agents-2026-04-01' \
    -H "Authorization: Bearer $ANTHROPIC_API_KEY"
```